**I added a domain entry for a site, and `curl` reaches it from the Claude Tag sandbox, yet Claude's fetch tool still can't open pages there. Why the mismatch?**

In an Anthropic-hosted Claude Tag environment, the two ways of opening a page obey different controls. A command such as `curl` that sends its request through Agent Proxy, the network boundary around the sandbox, is subject to the Agent Proxy rules, which include your domain entry. Claude's built-in fetch tool follows the environment's network access setting instead. Domain entries, blocked domains, and connectors have no effect on pages opened with the fetch tool. For fetch to work on that site, the channel's environment has to allow the host.